**Q: Setup for the Claude Cookbook vision notebook? Packages, imports, model.**

The notebook "Best practices for using vision with Claude" (published May 8, 2024) runs in Python and installs two packages, `anthropic` and `IPython`. It then imports three things, creates an Anthropic client and stores the model name in a constant:

```python
%pip install anthropic IPython

import base64
from anthropic import Anthropic
from IPython.display import Image

client = Anthropic()
MODEL_NAME = "claude-opus-5-5"
```

The notebook uses `base64` to encode image files before sending them to Claude, and `Image` from `IPython.display` to show each picture inside the notebook. The `client` object makes the requests through `client.messages.create`, with `MODEL_NAME` passed as the `model` argument, so the model being called is `claude-opus-5-5`.